Having once watched quality crater when Claude Opus 5.5 was set to `low` effort, the lead of a music-notation editor refuses to lower the setting on the Claude Fable model that now scans the code. The earlier experience does not carry over.

Anthropic's internal defect-search benchmark scored each model working alone by mean F1 over ten runs. Claude Opus 5.5 fell from 0.850 at `high` to 0.489 at `low`. Claude Fable 5.1 barely moved: 0.847 at `high` ($716 USD per run), 0.839 at `medium` ($603 USD), and 0.829 at `low` ($527 USD). Claude Fable 5.2, run before its release, lost 4.3 points from `high` to `low` and cost 37% less.

On either Fable model, lower effort is worth a trial on the editor's own repository, comparing defects found against the cost of the run.